Ingrid supports developers at a help desk, and a ticket arrives from someone finishing a contract. The person uses Claude Code through Amazon Bedrock, tried the usual sign-out command, and reports that it is missing.

Nothing is broken. While Claude Code is using Amazon Bedrock, the `/logout` command is unavailable, because authentication is handled through AWS credentials. Access in this setup comes from whichever AWS method was configured, such as a profile saved by `aws configure`, exported access keys, an SSO profile chosen with `AWS_PROFILE`, an `aws login` session, or an Amazon Bedrock API key in `AWS_BEARER_TOKEN_BEDROCK`. Ingrid replies that the missing command is expected behavior for Bedrock and that the AWS credentials are what authenticate the user. A person who wants different credentials can run `/setup-bedrock`, which reopens the wizard for changing credentials, region or model pins.